Every behavior change in the Anthropic SDK for Go needs a test that fails before the change and passes after it, or a reviewer reports the gap as Important. When a hand-written list duplicates fields, variants or names found in generated code, and missing one of them would cause a bug, the absence of a tripwire test is Important as well. Duplicated logic fixed in only one of its copies is a further finding at that level. These rules appear in `REVIEW.md` of anthropics/anthropic-sdk-go.